Consider a chat backend that rewrites its system prompt on the fourth turn and resends the earlier thinking blocks with the history. On Claude Sonnet 5.5 that Messages API request might go through. On Claude Sonnet 5.6 the API's check finds that content preceding a returned thinking block has changed, and altered tools or messages would fail in the same way. Code should be reviewed for such edits ahead of a switch. By default, the failure arrives as a 400 error described as "bound to a different conversation".